Buying a plan or usage credits happens on the web at claude.ai. A person working in the Claude Duet desktop app who needs either one does not have to find the site unaided, since the app opens claude.ai on their behalf. The purchase of plans and credits is not completed within Claude Duet for Mac itself.